**Q: I added a model to `modelPicker` that's newer than the Claude Code build we have installed, so it gets treated as unknown. Is there a workaround?**

Add `behavesAs` beside `model` on that row. It requires Claude Code v2.1.257 or later. Set the string to the ID of a model your version already knows, such as `claude-opus-4-8`. Claude Code then applies the known model's capabilities and effort defaults to the row rather than handling its model as unknown.

```json
{
  "modelPicker": {
    "options": [
      { "model": "your-newer-model-id", "behavesAs": "claude-opus-4-8" }
    ]
  }
}
```

Replace the placeholder with the real ID. `behavesAs` doesn't reroute anything: the row's label in the `/model` picker and the model ID Claude Code sends in requests both stay the same.